**Agent side of Zoom Cobrowse: steps, and which event means connected?**

The event is `session_joined`. As the zoom-cobrowse-sdk skill in the partner-built Zoom plugin describes the Zoom Cobrowse SDK agent flow, it starts with requesting a JWT with role_type=2, the agent role, from your server. The page loads an iframe pointed at the Zoom agent portal with that token, and the agent types the customer's 6-digit PIN. On connection, `session_joined` fires and the agent sees the customer's browser. The tools available during the session are annotations, remote assist and zoom. To exit, the agent clicks the "Leave Cobrowse" button.